At month end, a freelance bookkeeper named Ilse reviews billing for a client that sells software by subscription. She needs to browse whole sets of records and also check individual ones, and she must not change anything while doing so.

The client's data sits in Baremetrics, and the Baremetrics plugin for Claude suits this pattern because it pairs a list tool with a get tool for three kinds of record. Tools are the named actions that a plugin gives Claude. For subscriptions, the pair is `list_subscriptions` and `get_subscription`. For plans, it is `list_plans` and `get_plan`. For charges, it is `list_charges` and `get_charge`.

All six tools are read-only, like the rest of the plugin's access to Baremetrics SaaS analytics, so the client's records stay untouched. Ilse finds the plugin in the Claude marketplace and selects "Add to Claude".